A data analyst with a premium seat on a Claude Team plan planned her week as if she had one and a half times her normal allowance: the full weekly limit for everyday work, plus another half for Claude Fable 5.2. That arithmetic is wrong. The 50% figure for Claude Fable models (Fable 5.2, Fable 5.1, and Fable 5) caps how much of the existing weekly limit they may take. It adds nothing on top.

Her use of other Claude models comes out of the same limits, and her total can never go past the weekly limit. This holds on Max, Ultra, premium Team seats, and premium seats on seat-based Enterprise plans. To pace herself, she can open her usage settings, where she can track both Fable usage and usage of other models.